Every call from a transit agency's new usage exporter comes back 404 with two words, `Not found`, even the calls that only list things. The developer wonders whether the organization's data was wiped.

In Claude's Compliance API, a bare `Not found` (type `not_found_error`) means that the request did not authenticate or that the path does not exist. It does not report a deleted resource, and any endpoint can return it, list endpoints included. The developer should confirm that the key is sent in the `x-api-key` header and starts with `sk-ant-api01-` (Compliance Access Key) or `sk-ant-admin01-` (Console Admin API key), then check the path.

The Security posture endpoint, `GET /v1/compliance/organizations/{organization_id}/security_posture`, is an exception. A bare `Not found` there has other causes and does not indicate failed authentication; a missing or wrong-type key gets a 401 from that endpoint.